An operations analyst at a university, Hana, is building a dashboard of chat activity in Zoom. She searches her permission notes for something like `team_chat:read` that covers reports, and nothing fits.

The reason is the prefix. In the granular OAuth scopes reference of the Zoom plugin for Claude, part of Anthropic's knowledge-work-plugins repository, the Team Chat report endpoints use scopes (OAuth permission strings) that begin with `report:` instead of `team_chat:`. There are two, each listed only in an `:admin` form:

| Endpoint | Scope |
|---|---|
| Get chat sessions reports | `report:read:list_chat_sessions:admin` |
| Get chat message reports | `report:read:chat_session:admin` |

Hana should note that the scope for message reports is named `chat_session`, with no mention of messages, while the sessions report uses `list_chat_sessions`. A dashboard that calls both endpoints uses both strings.